The workspace selection of a Claude OpenTelemetry destination holds at most 1,000 workspaces. A destination is an OTLP endpoint that the Claude API sends spans to, and it receives the spans of the workspaces it covers. Workspaces are picked individually under the **Selected** option, which covers only those workspaces, and under **All except**, which covers the organization minus those workspaces. The **All** option covers every workspace, including the Default Workspace and workspaces created later.